# Practice problems: thinking streams in the Claude API

In these problems, "the header" is the `thinking-token-count-2026-05-13` beta header, which adds an `estimated_tokens` field to streamed `thinking_delta` events. The `display` setting controls what thinking text the response shows.

**1.** Four events report `estimated_tokens` of 120, 200, `null` and 80. What should a progress counter read?

*About 400. Each value approximates the reasoning tokens since the last estimate, so the client adds them. The `null` marks an event with no estimate and adds nothing.*

**2.** Estimates arrive close together, and then none comes for a longer stretch. Has the response stalled?

*The gap doesn't show that. Estimates have no regular interval.*

**3.** A request to Claude Opus 5.5 sends the header with `display: "summarized"`. Do estimates arrive? What about the same request to Claude Opus 5.6?

*Claude Opus 5.5 gives none, and Claude Opus 5.6 does give them. Only Claude Opus 5.6 and Claude Sonnet 5.6 provide estimates with any `display` value. Other models provide them with any value except `"summarized"`.*

**4.** A hand-written parser runs this Python line for every `thinking_delta`, where `blocks` holds the blocks started so far. When does it fail?

```python
blocks[event["index"]]["thinking"] += event["delta"]["thinking"]
```

*It fails when an estimate arrives inside a `redacted_thinking` block. That block type holds encrypted reasoning that was redacted for safety and has no text field, so the lookup raises a `KeyError`.*

**5.** Claude Sonnet 5.6 reaches `max_tokens` partway through its reasoning on a non-streaming request with `display: "summarized"`. What summary does the block hold?

*None. On Claude Sonnet 5.6 and Claude Opus 5.6 the summary comes after the reasoning ends, so a limit, a refusal or an error that interrupts it leaves no summary, streaming or not.*